**The Four Apps of Claude for Microsoft 365 Compared**

Anthropic's Claude for Microsoft 365 does different work in each of the four applications it supports. Claude for Excel, PowerPoint, Word, and Outlook are generally available, and every paid Claude plan includes them.

| App | What Claude does there |
|---|---|
| Claude for Excel | Answers questions about any cell, updates assumptions without breaking formulas, and builds models from scratch |
| Claude for PowerPoint | Builds slides in the user's template, edits what the user has selected, and generates native charts and diagrams |
| Claude for Word | Edits with tracked changes, responds to comment threads, and updates content using company styles |
| Claude for Outlook | Triages the inbox in one prompt, drafts replies that wait for the user to send, and finds time across calendars |

Word and Excel can each start from material the user already has. In Word, that material can be a brief, a dataset, or a thread. Claude drafts sections from it in the user's own heading styles, fills tables in place, and leaves the numbering intact. For Excel, the starting point can be a Word brief: asked for the model behind it, Claude opens Excel, takes the figures from the document, and writes real formulas over multiple tabs.

Outlook is where messages go to other people, and Claude for Outlook does not send them on its own. Both email drafts and calendar invites appear in Outlook's native compose form, where the user clicks send.